Suppose an agent's status messages run too long for your product, or leave out what your users want to see. With Claude Opus 4.8, the fix for poorly fitting user-facing updates is in the prompt. Spell out the form the updates should take, and include sample updates alongside that description. This remedy covers both the length of the updates and their contents.